`BetaManagedAgentsSessionThreadStatusRunningEvent`, `BetaManagedAgentsSessionThreadStatusIdleEvent`, `BetaManagedAgentsSessionThreadStatusTerminatedEvent` and `BetaManagedAgentsSessionThreadStatusRescheduledEvent` are the four thread status events in the beta Claude Managed Agents session event stream on Amazon Bedrock (`GET /anthropic/v1/sessions/{session_id}/events/stream`). Running means the thread has begun executing. Idle means it has yielded and awaits input. Terminated means it will accept no further input. Rescheduled means it hit a transient error and is retrying automatically. Each event is emitted on the thread's own stream, and for child threads it is also cross-posted to the primary stream.